An internal writing tool at a publishing house has a model dropdown and an "instant answer" checkbox that makes Claude reply without reasoning first. The developer wants to grey out the checkbox for models that can't do this, and so far he has been finding out by trial and error.

The checkbox corresponds to turning off thinking in the Messages API, which these models support:

- `claude-opus-5`
- `claude-sonnet-5-5`
- `claude-sonnet-5`
- `claude-haiku-5-5`
- `claude-haiku-4-5-20251001`
- `claude-opus-4-8`
- `claude-opus-4-7`
- `claude-opus-4-6`
- `claude-sonnet-4-6`
- `claude-opus-4-5-20251101`

Claude Sonnet 5.6 is not among them, because it always thinks. The `thinking.type` value depends on the model: Claude Sonnet 5.5 takes `"between_tools"`, while Claude Haiku 5.5 and Claude Opus 5 take `"disabled"`, all three at `high` effort or lower. He can also read `capabilities.thinking.types` from the Models API to check which value a model accepts.